A game studio's tooling developer adds Claude to a new playtest feedback channel in Slack. The call comes back with `400`, complaining that the chosen model isn't one the organization is offered, and he wonders whether he has to clean up and start over.

This is the Claude Tag API error `slack_channel_set_up_settings_refused`. The API is a beta available only to Claude Enterprise organizations. Its message follows this pattern, where braces mark the parts that vary:

```text
settings.{setting}: {reason}
```

A setup request sets the channel up first and applies settings second, and only the first step went through. The channel stays set up with nothing stored.

He corrects the setting that the message names, here `settings.model`. Then he has two options: change the channel's settings, using the new ID in `error.details.slack_channel_id`, or send the setup request again.